**Finding an interactive Claude Code session when its ID doesn't match**

After `No conversation found with session ID`, you can locate an interactive session by browsing for it and skip the ID altogether. Running `claude --resume` opens the session picker; expand its list to cover all projects on this machine and choose the session there. Browsing won't reveal sessions started by `claude -p` or the Agent SDK, which the picker leaves out. The key that expands the list is `Ctrl+A`.